Hobbyists photograph circuit boards up close and ask an electronics-repair app what looks burnt. The developer sends the photos at full size and, after leaving Claude Haiku 4.5 for Claude Haiku 5.5, sees each one consume more tokens.

The two models belong to different image tiers, which set the size above which an image is downscaled:

| Model | Tier | Long edge | Visual tokens |
| --- | --- | --- | --- |
| Claude Haiku 5.5 | High-resolution | 2,576 pixels | 4,784 |
| Claude Haiku 4.5 and earlier Haiku models | Standard | 1,568 pixels | 1,568 |

An image above either limit of its tier is downscaled. Since Claude Haiku 5.5's limits are higher, large images can cost more: one of 2,000 by 1,500 pixels uses about 2.5 times as many visual tokens as on Claude Haiku 4.5. The developer recounts typical photo requests with `model` set to `claude-haiku-5-5` and updates the cost estimate.